**The Zoom Cobrowse SDK session lifecycle**

Anthropic's knowledge-work-plugins repository on GitHub has a partner-built section, and the Zoom plugin lives there. It is a Claude plugin for planning, building and debugging Zoom integrations. One of its skills, cobrowse-sdk, covers the Zoom Cobrowse SDK and includes a concept page titled Session Lifecycle.

A Cobrowse session involves two roles, a customer and an agent, and each role has its own page. The skill describes the typical flow between them in five steps:

1. The SDK is initialized on the customer and agent pages.
2. Role-specific JWT tokens are generated.
3. The customer starts a session and receives a PIN.
4. The agent joins using the PIN.
5. Session events track the session's states.

The first two steps are preparation. According to the skill, the SDK is initialized in two places, on the customer page and on the agent page, and the JWT (JSON Web Token) tokens are generated after that. The tokens are role-specific, which means they differ by role and are not one shared kind for both parties.

Steps three and four bring the two parties together. The customer acts first by starting the session, and the customer is the one who receives the PIN. The agent then enters the existing session with that same PIN. The skill presents this order as the typical flow.